# Four support tickets: "I fixed it and I'm still blocked"

All four come from a Claude Enterprise organization whose AI security server, called through Inference hooks, evaluates the full transcript of each governed request and returns allow or deny.

**Ticket 1, Claude Desktop.** *"I edited the blocked message and reworded it. The spreadsheet was the flagged part."*
Editing the denied message, or an earlier one, is the correct move in claude.ai, and a corrected copy sent as a new message would not be. The miss is the attachment: in Claude Desktop and on the web, an edit resends attachments unless the user removes them. Edit again and remove the spreadsheet.

**Ticket 2, Cowork.** *"I used Restart from here twice."*
**Restart from here** resubmits the message exactly as it was. If the denied message is the latest one, edit it, keeping in mind that attached files go out again with the edit.

**Ticket 3, Claude Code.** *"I ran `/rewind` and chose my most recent prompt."*
The content entered three prompts earlier, so it survived. Run `/rewind` again, select the prompt that first introduced it, pick **Restore conversation** if that choice appears, and edit or clear the prompt that lands back in the input field.

**Ticket 4, Claude Tag.** *"I sent `@Claude !restart` right away."*
A restarted session rereads whatever messages remain in Slack, and the denied one was untouched. Edit it first, or delete it if it is a reply. Then send `@Claude !restart` by itself in the place where Claude was answering, which is either that thread or the top level of the channel.